**Q: Juno pulls straight from my hospital's electronic records, correct?**

Not at the time of Anthropic's case study on Juno, when direct integrations with health systems' electronic records were still in development. The agents in Juno, an AI health assistant for chronic illness, work from the health data each person chooses to share. Users upload their medical history, records, diagnoses and medications directly into the app. Juno also pulls in data from connected devices and wearables where available. A Gmail connection, newly available when the case study was written, lets users import test results and referral letters buried in their inboxes.